**Prerequisites for routing coding tasks from Slack**

For coding tasks to be routed out of Slack, the user needs access to Claude Code on the web. The workspace also needs the Claude app, which is installed through the Slack App Marketplace, and the user has to authenticate with a Claude account. With those steps done, mentioning @Claude on a coding task gets things started. These were Anthropic's getting-started instructions for the Claude Code and Slack integration at its launch on December 8, 2025.